A controller must review a colleague's request to tidy a shared expense workbook. He wants to know which columns are affected, how many cells are involved and what would be done to them, all before a single cell is altered.

The third step of the clean-data-xls skill provides this view. The skill, which sits in the financial-analysis plugin of Anthropic's anthropics/financial-services repository, tells Claude to show a summary table before changing anything in the spreadsheet. The table has four columns:

| Column | Issue | Count | Proposed Fix |
|---|---|---|---|

Reading across, the controller sees the spreadsheet column concerned, the kind of issue found there, the count, and the fix that Claude proposes. This proposal follows the scoping and detection steps, and the fixes are applied only in the fourth step.